**Using `find` to catch an invalid element tree**

`find`, on the handle that `$.ui.mount` returns in a Claude Code mod test, is the way to catch an element tree that isn't valid for the app named in `surface`. Point it at an element that the mod's own hook adds. This check has a limit: the test doesn't examine how the app paints a tree, so a new layout should be viewed in a real session too.

```typescript
// ui is the handle; the mod's ui.render hook adds the element keyed 'more'
expect(await ui.find({ key: 'more' })).toBeDefined()
```